**Lost state in one case, a rejected request in another**

Leaving out one value has two different outcomes in programmatic tool calling on the Claude API. On an ordinary request, you get a new container, the same kind the code execution tool uses, and earlier state is not carried over. On a request that answers a tool call which paused code is waiting for, the API rejects it. The value is the container ID, found in the previous response and sent back on the next request:

```json
"container": { "id": "container_xyz789", "expires_at": "2026-01-20T14:30:00Z" }
```